**Q: Chain 3, overnight, hits something it would normally ask about. What shows up on the page?**

Chain 3 is the unattended overnight run in the Claude for Manufacturing plugin. Where an attended run would ask before relying on something, the plugin's `approval-gates.md` file tells Chain 3 to do three things. It shows the result labelled provisional, so the page is still useful at the 6am meeting. It shows both sides verbatim, in the spelling each source actually used. And it lists what it relied on as proposed, awaiting approval, so that a person reading the page can accept or reject each item.